**Q: Odd one: on `anthropic` 1.x my synchronous Python script still gets a message out of `r.parse()`, but my raw-response logging line with `r.text` no longer shows the body. No async anywhere. What changed?**

Both observations match 1.x. On the sync client, `.with_raw_response` now returns `APIResponse`, where `r.parse()` works as it did in 0.x but the body accessors are methods. `r.text` must be written `r.text()`, and `r.content` is replaced by `r.read()`, which has a different name rather than just added parentheses.

```python
r = client.messages.with_raw_response.create(...)
message = r.parse()   # same as 0.x
body = r.text()       # was r.text
data = r.read()       # was r.content
```

Sync code breaks on these two accessors even though nothing in it is awaited, so it needs edits when upgrading the `anthropic` Python SDK from 0.x.